**Two retrieval projects landed on my desk: court opinions for one team, analyst notes on bank stocks for another. Is there anything from Voyage AI tuned for those fields?**

Yes, there is a domain-specific embedding model for each. Use `voyage-law-2` for legal tasks, which covers the court opinions, and `voyage-finance-2` for finance-related tasks, which covers the analyst notes. More domain-specific training data generally produces better in-domain embeddings, and that is the reason to consider these over a general-purpose model such as `voyage-4`.

Both projects are retrieval, so set `input_type` to `"document"` for the stored texts and `"query"` for searches. If the results feed Claude, note that the embeddings come from Voyage AI by MongoDB, a separate provider, because Anthropic does not offer an embedding model. Assess several vendors before committing.